# Briefing: What the Zoom Plugin's Team-Chat API Reference Covers

**What it is.** Anthropic's knowledge-work-plugins GitHub repository contains a partner-built Claude plugin for Zoom, which helps with choosing the right Zoom surface, shaping implementations and debugging failures. Inside its team-chat skill is a file titled "API Reference Pointers", stored at `partner-built/zoom-plugin/skills/team-chat/references/api-reference.md`.

**How much weight it carries.** The file is brief on purpose. Its opening line reads: "This doc is intentionally lightweight; prefer the official REST reference for the authoritative schema." When a question concerns the schema of a Zoom API call, Zoom's official REST reference is therefore the preferred authority over the plugin's file.

**What it says user-level integrations typically need.** The file describes Zoom's Team Chat API as user-level and lists three typical needs under it. The first is to list channels. The second is to post, either to a channel or to a DM, which is a direct message. The third is to reply in threads.

**What it offers for debugging.** The notes at the end deal with a single failure, the "invalid access token" error. Anyone who sees that error is told to check three things. One is the type of app, specifically General App OAuth versus the other types. Another is the scopes. The last is whether the user re-consented after scope changes, a question that arises whenever the scopes have been altered.